Kwame trains audio models under WSL. His project has an `output` shortcut that points to a large second disk, and he had allowed Claude Code's restricted commands to write through that shortcut. After an update, the writes stopped working.

The shortcut is a symlink, and the restriction is the Bash sandbox, which limits where Claude Code's shell commands can write. Claude Code 2.1.323 (November 12, 2026) changed the Bash sandbox on macOS, Linux and WSL to ignore write access granted through a symlink that sits in a writable folder and leads elsewhere or to a missing path.

Kwame's link fits that description: it lives in his writable project folder and leads to another disk. The fix is to grant the real path. He looks up where `output` actually points and gives write access to that location in place of the link.